Testing an interactive component with real users does not require developer resources for teams at Canva, and designers there can simulate user testing of templates and iterate on it. For the template work, an AI tool fills Canva templates with content from screenshots. Anthropic's customer story, which calls these two use cases component building and design prototyping, identifies the tool supporting both as Claude.